The "Universal Formula" is the Zoom plugin's five-step summary for implementing any feature of the Zoom Windows Meeting SDK. The plugin's guide, partner-built and kept in Anthropic's knowledge-work-plugins repository, says the pattern works for all 35+ controllers. In the steps below, `[Feature]` stands for a feature name, and the listener must implement all of the interface's methods.

```
1. Read header file → Find I[Feature]Controller and I[Feature]Event
2. Implement event listener → Inherit I[Feature]Event, implement all methods
3. Get controller → meetingService->Get[Feature]Controller()
4. Register listener → controller->SetEvent(new YourListener())
5. Use features → Call controller methods
```